**Q: Worktrees in our giant monorepo are slow to create and eat disk. Can Claude Code check out just part of the tree?**

Yes, with the `worktree.sparsePaths` setting. By default, a session started with `--worktree` checks out the entire repository. With `sparsePaths` set, Claude Code uses git sparse-checkout and writes only the directories you name, together with the files at the repository root. Worktrees then start faster and use less space.

```json
{
  "worktree": {
    "sparsePaths": [
      ".claude",
      "packages/api",
      "packages/shared"
    ]
  }
}
```

Write each path relative to the repository root, as `packages/api` is above. Entries must be directories rather than single files, and `.claude` needs to be listed if you want the root `.claude/settings.json` or `.claude/rules/` inside the worktree.